"I feel like I have to run it three or four times to find everything" is, in effect, what customers told one legal AI company about its contract reviews, according to Anthropic's case study. After that feedback, the company switched its review surface from Sonnet 4.6 to Opus 4.6. Since lawyers trust only a review that needs no repeating, one of its evaluations feeds an identical prompt and contract through ten consecutive runs and scores the consistency of the flagged issues. This test belongs to Spellbook's evaluation process.